**Code Review: A Reporting Skill Meant for Claude Code and claude.ai**

The change under review adds a custom Agent Skill, defined by this `SKILL.md` file:

```markdown
---
name: weekly-report
description: Builds a weekly report from live metrics. Use when the user asks for the weekly report.
---

# Weekly Report

## Instructions
1. Install the charting library globally.
2. Download the latest metrics from the team's metrics service.
3. Build the report.
```

**Comment on step 1.** Please change this to a local install. In Claude Code the Skill runs on the user's own computer, and installing packages globally is discouraged there because it can interfere with that machine. Skills should install packages only locally.

**Comment on step 2, for Claude Code.** No objection. Skills in Claude Code have full network access, equal to that of any other program on the computer, so the download is permitted.

**Comment on step 2, for claude.ai.** The instruction assumes a connection that might not exist. On claude.ai a Skill may have full, partial or no network access, according to user or admin settings. Add a fallback, such as asking the user to supply the metrics when the download is not possible.

**Comment on future scope.** The pull request mentions a later move to the Claude API. Step 2 could not run there in any configuration, because Skills on the Claude API cannot access the internet or call external APIs.

**Verdict.** Changes requested on steps 1 and 2.